**Q: Someone at an account viewed one of our docs pages, and a colleague of theirs signed up for our event. Does either count for much in Common Room's signal framework?**

Both can. The signals guide in the Common Room plugin's account-research skill files them under community signals, its 2nd-party category. A view of a specific documentation page is taken to mean that the person is researching a specific feature. That view is high value on one condition: it has to be tied to an expansion area. Event registration or attendance carries no such condition in the guide, which describes it as a "strong engagement and intent signal". For the docs view, then, check which page was read and whether it relates to an expansion area.